A review workflow on the Claude API may sit idle until someone approves a step, and its prompt cache can expire in the meantime. Measure each gap from one request's start to the next request's start, because time spent generating uses up cache lifetime, and study the full spread of gaps, since the mean can mislead. Where pauses cause misses but stay under an hour, writes at 2x base input (versus 1.25x by default) can pay off; past an hour they cost extra. That pricier option is the 1-hour cache duration.